Setting up a scheduling agent for a community theater, a volunteer developer scrolls a dropdown looking for the connection to the box-office system on the theater's own network. A colleague created the tunnel yesterday, yet it isn't listed.

He is adding a server through an MCP tunnel, which Claude Platform offers in research preview for reaching MCP servers in private networks. In the Claude Console's **Create session** dialog box for Claude Managed Agents, after choosing to create a new agent, he clicks **MCP server** under **MCP servers**. A card appears, and tunnels show at the top of its **Select a server** dropdown menu.

Two conditions decide what is listed. The tunnel must belong to the workspace selected in the sidebar's workspace picker, and it must have an active CA certificate. He should switch to the colleague's workspace if it differs, and check **Certificates** on the tunnel's detail page.